**Where does it go? A placement guide for lesson materials**

Anthropic's k12-lesson-plan-creation skill, in the repository anthropics/k12-teacher-skills, has Claude render a lesson from the content file `lesson.json` into Claude Docs and one Design canvas. The canvas is divided into canvas pages, and each canvas page holds artboards, one for each printed sheet. The skill's rules settle where several kinds of item belong.

**Is it a tier, a translation or an extra printable?** It goes on its own page of the same canvas, as another series of artboards.

**Is it a graphic the teacher projects?** It goes on its own canvas page, named "Teacher figures".

**Does it only work on a screen?** It stays off the page.

**Is it a cut-out?** It is drawn at true size.

**Is it a number line or another drawing?** Its end labels and marks sit inside its own box with room to spare, because anything touching the edge is cut off.

**Is it a `callout` in a Claude Doc?** The teacher must be able to spot a callout at a glance mid-lesson, so it stands apart from the surrounding script as a quote block or a one-cell table. Its label is bold and sits on the first line.

**Is it something students read or use that isn't in `lesson.json`?** It doesn't belong on a page yet. Decoration is the only exception. When Claude adds something while designing, it puts the addition into `lesson.json` and the plan first.